# Decision guide: what should a Python Agent SDK hook return?

A hook callback in the Python Agent SDK reacts to a Claude Code event such as `PreToolUse`. It can be an async function with this signature:

```python
async def my_hook(
    input_data: dict[str, Any], tool_use_id: str | None, context: HookContext
) -> dict[str, Any]:
```

A tool hook inspects `input_data["tool_name"]` and `input_data["tool_input"]`. What it returns depends on its job.

**The hook only observes.** Return an empty dict. A hook that prints the name of each tool has no decision to make.

```python
print(f"Tool used: {input_data.get('tool_name')}")
return {}
```

**The hook must stop a tool call.** In a `PreToolUse` hook, return a denial with a reason. This fits a Bash call where `input_data["tool_input"].get("command", "")` contains `rm -rf /`.

```python
return {
    "hookSpecificOutput": {
        "hookEventName": "PreToolUse",
        "permissionDecision": "deny",
        "permissionDecisionReason": "Dangerous command blocked",
    }
}
```

A validating hook usually needs both of these returns: the denial for commands that fail the check, and `{}` for all others.

**The hook's execution should be deferred.** Return the shape called `AsyncHookJSONOutput`:

```python
class AsyncHookJSONOutput(TypedDict):
    async_: Literal[True]
    asyncTimeout: NotRequired[int]
```

Setting `async_` to True defers execution. `asyncTimeout` may be left out, and when given it is a number of milliseconds. Keep the underscore in Python, since the SDK automatically renames the key to `async` when it sends the output to the CLI.

These returns all belong to the union `HookJSONOutput`. The deferral is its async member, and the other member is `SyncHookJSONOutput`, which carries `hookSpecificOutput`.